**Identical agents, one cached prefix**

Suppose a Claude Code dynamic workflow, a script that runs many subagents, launches one agent per file, and all of them use the same working directory, output schema, tools, agent type, effort level, and model. Their tools-and-system-prompt prefix comes out the same. Once one of them has started responding, any matching agent that begins afterward in that run can reuse the cached prefix on its first request. The mechanism is the prompt cache, which agents within a single workflow run are able to read from each other.